Before wiring up a live agent, a ceramics wholesaler's developer wants a realistic test fixture for the message that arrives when a generated catalog has been graded.

In Claude Managed Agents (beta), a task with a rubric is called an outcome, and a separate grader scores each iteration. Finishing one iteration produces a `span.outcome_evaluation_end` event:

```json
{
  "type": "span.outcome_evaluation_end",
  "id": "sevt_01jkl...",
  "outcome_evaluation_start_id": "sevt_01def...",
  "outcome_id": "outc_01a...",
  "result": "satisfied",
  "explanation": "All 12 criteria met: ...",
  "iteration": 0,
  "usage": {
    "input_tokens": 2400,
    "output_tokens": 350,
    "cache_creation_input_tokens": 0,
    "cache_read_input_tokens": 1800
  },
  "processed_at": "2026-03-25T14:03:00Z"
}
```

`result` drives what happens next and is one of `satisfied`, `needs_revision`, `max_iterations_reached`, `failed` or `interrupted`. `iteration` is 0-indexed, and `usage` holds four token counts. A second fixture is worth adding: when an outcome is interrupted before evaluation starts, `outcome_evaluation_start_id` is an empty string rather than an event ID.